The `anthropic-beta` header is how a request opts in to Claude beta features on the Claude API, and four other platforms read it the same way: Claude Platform on AWS, Microsoft Foundry, Google Cloud, and Claude in Amazon Bedrock on its `bedrock-mantle` endpoints. A beta carries one name everywhere it is accepted, so no platform-specific spelling is needed. Acceptance does vary, however: a given platform may not support a given beta.

```
anthropic-beta: thinking-binding-controls-2026-08-01
```